Callers to a restaurant's phone-ordering line ask a question, hear nothing, and say "hello?" The website's chat has the same trouble: a blank box until Claude's answer appears.

Silence before the first visible output has its own set of levers on the Claude API. Streaming delivers the response as it is written. The thinking display controls what the user sees of the reasoning. The application can show a status line in the chat or speak a holding phrase on the phone, such as "Let me check that." Another option is no thinking up front, which is done by turning thinking off.

These levers change how long the wait feels more than how long it is, so the developer shouldn't expect total time to drop much. A thinking display setting can also delay the first text, which makes time to the first words worth measuring after any change to it.